**Porting notes: moving an Enterprise Frontier Safeguards setup script from Go to PHP**

Suppose a team has a Go program that creates its Enterprise Frontier Safeguards (EFS) workspace through the Claude Platform Admin API, and it now wants the same program in PHP. The request means the same thing in both languages, but three field names are spelled differently.

| Admin API field | Go SDK | PHP SDK |
| --- | --- | --- |
| `safeguards_storage` | `SafeguardsStorage` | `safeguardsStorage` |
| `transcripts_storage` | `TranscriptsStorage` | `transcriptsStorage` |
| `external_key_id` | `ExternalKeyID` | `externalKeyID` |

A C# port would reuse the Go column unchanged. A Java port would share PHP's two storage names but write the key field as `externalKeyId`, ending in a lowercase `d`.

**Behavior to preserve**

1. Both storage fields point at the company's bucket. Reading the bucket once and using it for both is a simple way to keep them equal. If they name different buckets, Safety Cases and Transcripts (readable copies of prompts and responses) might not arrive.
2. The key field is set only when the company uses a customer-managed key, which is optional. Attaching one is permanent, so check the value before the first run.
3. A response of `baa_confirmation_required` ends the scripted route. The program should stop and tell the operator to create the workspace in the Claude Console.

**When the script shouldn't run at all**

A company that needs approval of a user profile for its whole application creates the workspace in the Console, because the Console can request that approval. The whole creation step is skipped if every customer holds their own key and bucket.